**Extensions that execute JavaScript in the tool**

During a review of developer tooling, Kwame, a security lead at a manufacturing company, hears that some Claude Code add-ons run JavaScript inside the tool itself. He asks the administrator whether the company has any say over those, or whether it would have to give up plugins entirely.

Those add-ons are called mods. A mod is a Claude Code plugin that runs JavaScript inside Claude Code. An organization can turn mods off, or it can limit them, so Kwame's team has a choice between the two rather than an all-or-nothing decision about plugins.

Because mods are plugins, the broader picture matters to his review as well. Administrators use managed settings to decide which plugins Claude Code installs and allows on every machine, and they should review what a plugin can run on a machine before approving the marketplace, or plugin catalog, that supplies it.